**What best-effort revocation checking allows and rejects**

Best-effort revocation checking, turned on in curl with `--ssl-revoke-best-effort`, is the workaround for installing Claude Code on Windows networks that block certificate revocation lookups. In this mode, curl carries on when the revocation server can't be reached. It still refuses a certificate that is known to be revoked. Browsers handle revocation the same way.